A museum's collections agent on Claude Opus 4.6 (`claude-opus-4-6`) cross-checks loan records, condition reports and shipping dates. Its developer copied settings from a Claude Haiku 4.5 project: a token budget for reasoning plus a beta header. The logs show no reasoning between one lookup and the next.

The mode is the cause. Claude Opus 4.6 offers both adaptive thinking and legacy manual extended thinking (`type: "enabled"` with `budget_tokens`), but only the adaptive mode interleaves, meaning that Claude thinks between tool calls. The `interleaved-thinking-2025-05-14` header covers Claude Sonnet 4.6 (deprecated there), Claude Opus 4.5, Claude Sonnet 4.5 and Claude Haiku 4.5, and Claude Opus 4.6 is not among them.

Sending `thinking: {"type": "adaptive"}` solves it, with depth set through `effort` in `output_config`. The parameter must be present, because thinking is off by default on Claude Opus 4.6.